The RSVPify connector for Claude can generate a custom report or an event wrap-up. Its Claude marketplace listing offers this sample prompt: "Give me a wrap-up for the Leadership Summit – attendance, top registration questions, dietary requirements, and revenue". The user names the event and the four items to cover, and the request is made within the conversation with Claude.